**A morning summary without retyping the prompt**

Every weekday, Priya, a sales operations analyst, opens Claude Desktop on third-party (3P) and pastes the same request for a pipeline summary. She wants it to happen while she is still getting coffee.

A scheduled task does this. It is a prompt that a user saves with a schedule, such as every weekday at 8:00 AM, on the **Scheduled** page in the Claude tab or the Code tab. At each scheduled time, the app runs the prompt in a new session, even when she is away, provided that her device is awake and the app is open.

A recurring task starts up to ten minutes after its scheduled time, so an 8:07 start is normal. If the timing matters, Priya turns on **Run at the exact time** for the task on the Claude tab's **Scheduled** page.